Role prompting with XML tags means giving Claude a specific role as context, such as General Counsel, and using XML tags to provide that context. For contract analysis, this helps Claude catch critical legal issues and risks that might otherwise be missed. The claim comes from a reference answer in the evaluation set of the Claude Cookbook guide "Retrieval augmented generation", published July 2, 2024, and it concerns the Claude models of that time.